The internal communications lead at a hotel group wants new welcome videos on the meeting room screens and fresh background pictures, and her developer asks which permission the app needs from Zoom.

The answer is `room:write:admin`, a classic OAuth scope, meaning a permission that an app requests. According to the classic scopes reference in the Zoom plugin's oauth skill (`anthropics/knowledge-work-plugins`), it covers Digital Signage management: content items, content folders, URLs, image or video files, library playlists, the rooms where playlists are published, and Update E911 digital signage. The videos go through Add a digital signage image or video.

For the pictures, the scope includes adding, updating and deleting folders and content in the Zoom Rooms background image library. It also reaches calendar services, through Add a calendar resource to a calendar service, Delete a calendar resource, Delete a calendar service and Start calendar service sync process.